**Q: Evaluating languages for a Claude project where the model calls our functions. What does Go cover, and what's missing?**

Anthropic's Go SDK gives you two things here. It supports the Claude API, so you can send requests with `client.Messages.New`. It also supports tool use through `BetaToolRunner`, which is a beta feature.

The gap is the Agent SDK, which is not yet available for Go. If your design depends specifically on the Agent SDK, Go can't provide it at present. If what you need is API access plus tool use, and a beta component is acceptable, the Go SDK covers it. Install it with:

```bash
go get github.com/anthropics/anthropic-sdk-go/v2
```